# Design note: a search subagent without Bash in Claude Code

**Goal.** We want a Claude Code subagent (a helper with its own context window) that finds files and searches their contents without shell access. The team works on macOS, Linux, and WSL.

**Starting point.** On those three platforms, Claude Code omits two tools from the default set: Glob, which finds files by name pattern, and Grep, which searches file contents. Searching happens through the Bash tool with `find` and `grep`, which in Claude's shell run embedded versions of `bfs` and `ugrep`.

**Option considered: take Bash away from the session.** A permissions deny rule, the `--disallowedTools` flag, or `--restricted` can remove `Bash`, and Glob and Grep then return. We rejected this because the main session still needs its shell.

**Decision.** The subagent's `tools` field lists `Glob` and `Grep` and leaves out `Bash`. Both conditions matter: a tool has to be listed, and `Bash` has to be absent. The listed tools come back for this subagent only. One exception applies: if someone runs the definition as the main session agent through `--agent` or the `agent` setting, the listed tools come back for the whole session.

**Constraint if we pin its directory.** Adding `isolation: worktree` gives the subagent a pinned working directory, which limits the `EnterWorktree` tool. Such a subagent can use only the `path` form, which switches into an existing git worktree, and the destination must sit under `.claude/worktrees/` of the session's repository. A session that is already inside a worktree has the same restriction.